`description` is one of the two mandatory frontmatter fields in `SKILL.md`, the main file of an Agent Skill for Claude. Its validation has three parts: the value must not be empty, it may run to a maximum of 1,024 characters, and it may not include XML tags.

```yaml
description: Extracts text from PDF files. Use when the user asks for the text of a PDF.
```

The other required field, `name`, has a much shorter limit of 64 characters.